"How much traffic does this check generate?" asks the person who holds the budget for a podcast show-notes generator on Claude Haiku 5.5. A developer wants to confirm that the Claude API notices when old messages are rewritten.

The tool is the self-test of `drop_block_probe.py`, the Python probe for preserved thinking, the check that ties each `thinking` block to the conversation that produced it. The self-test sends three short requests:

1. A one-turn conversation that mints a thinking block.
2. An honest replay of that block as turn two, with nothing changed.
3. A replay with the first user message edited.

All three are billed at the model's normal rates and carry the `thinking-binding-controls-2026-08-01` beta. The developer states the cost and gets approval first, as for every run that exercises the model, and then records the responses to both replays.